**Q: How much did breaking up the agent improve results in the StockPilot workshop, and how solid is that number?**

According to the workshop's measured results, decomposing the inventory agent raised its eval score from 71% to 92%. StockPilot, a Code with Claude 2026 workshop, takes an agent with 12 tools, 3 hardcoded subagents and a 402-line system prompt and reworks it on Claude Managed Agents, scoring it on 12 eval tasks. A single run won't necessarily land on those figures, because the workshop states that LLM variance is ±8 points per run. The ranges are recorded in `evals/reference_scores.json`.